A forum for IT hobbyists summarizes each thread automatically with Claude Haiku 5.5. Most summaries arrive normally, but the job sometimes gets no usable summary for a thread. The developer assumes that the API will pass such requests to another model by itself.

Those cases may be refusals. On Claude Haiku 5.5, safety classifiers can end a request with this stop reason, the response field that says why generation ended:

```json
{"stop_reason": "refusal"}
```

Claude Haiku 5.5 has no server-side fallback, so the API does not retry the refused request on a different model. The handling belongs in the application. The summary job should check whether `stop_reason` equals `"refusal"` before treating the response as a summary, then take its own path, for example marking the thread as unsummarized and moving on to the next one.